**Sixteen advisors, including a Haiku model, for one Opus executor**

An Opus model can take planning advice from Claude Haiku 5.5 through the advisor tool, a beta feature of the Claude API in which the request's model (the executor) consults a second model (the advisor). The executor that allows this is `claude-opus-4-6`. Besides `claude-haiku-5-5`, its tool definition may name `claude-sonnet-5`, `claude-sonnet-5-5` or `claude-sonnet-5-6`; `claude-opus-4-6` itself, `claude-opus-4-7`, `claude-opus-4-8`, `claude-opus-5`, `claude-opus-5-5` or `claude-opus-5-6`; `claude-fable-5`, `claude-fable-5-1` or `claude-fable-5-2`; or `claude-mythos-5`, `claude-mythos-5-1` or `claude-mythos-5-2`. That makes 16 choices for the tool's `model` field.